Smart reports, the Claude Enterprise feature that shows a team's work with Claude and what it costs, are off by default. Each organization can run up to 10 of them a month at no charge. Anthropic stated both the default setting and the monthly allowance in the Claude changelog entry announcing that smart reports were generally available.